**Decision guide: opt roles out of Inference hooks, or opt them in?**

Inference hooks (Claude Enterprise only) send requests to your AI security server for an allow or deny verdict. To narrow coverage by role, turn on **Limit by role** under **Who is inspected** and pick one **Inspect** value. An organization uses exclusions or selected roles, never both.

**Pick Everyone except excluded roles when inspection should be the norm.** It is the starting value. The list behind **Select roles to exclude** begins empty, which leaves every governed request inspected. Changing it takes identity management permission, and role membership is edited separately through **Manage roles**. Check three conditions first:

- Only custom roles that your organization created are offered; built-in roles are not.
- Holding an excluded role is not enough. The member must also be set to **Custom roles**.
- The exclusion covers the user's interactive sessions. With **Check files** (beta) on, it also removes that member's file checks and your file size limit for them.

**Pick Only selected roles when you want a trial on part of the organization.** Clear every excluded role before switching. The coverage is narrower than the name suggests:

- Inspection needs both the **Custom roles** setting and a selected role. A member set to **User**, **Owner** or **Primary owner** is skipped even with a selected role assigned.
- If nobody meets both conditions, nobody is inspected.
- Roles whose **Capability access** is **All capabilities** or **All generally available** get no special treatment and count only when selected.
- Requests with no member behind them are skipped, such as API key requests and Claude Tag conversations in Slack.

That last point often decides the matter: **Only selected roles** cannot bring API key requests under inspection.